**Zoom Scribe webhook verification**

Webhook verification for Zoom Scribe uses two headers together with HMAC-SHA256 and a `sha256=` prefix. The headers are:

```
x-zm-signature
x-zm-request-timestamp
```

The official zoom/scribe-quickstart repository confirms this scheme, as recorded in the Samples Validation reference of the Scribe skill in the Zoom plugin, a partner-built Claude plugin in anthropics/knowledge-work-plugins.